# Coordinate or reference: two ways to aim a browser action in the beta Messages API

In the browser toolset of the Claude platform's beta Messages API, the type `BetaBrowserClickTarget` says where an action should happen. It comes in two variants, which locate things in different ways.

| | `BetaBrowserCoordinateTarget` | `BetaBrowserRefTarget` |
|---|---|---|
| What it names | A point in the browser viewport | An element on the page |
| `type` value | `"coordinate"` | `"ref"` |
| Other fields | `x` and `y`, both numbers | `ref`, a string |
| Frame or origin | Viewport pixels, the same frame as a full-viewport screenshot | A prior `read_page` or `find` result |
| Limits | `x` and `y` each have a minimum of 0 | Scoped to one tab and can go stale |

For a coordinate target, `x` counts pixels from the left edge of the viewport and `y` counts pixels from the top edge.

```json
{ "type": "coordinate", "x": 120, "y": 340 }
```

A reference target carries a string such as "ref_7". That string is scoped to the tab that produced it, and it becomes stale after navigation or a major re-render.

```json
{ "type": "ref", "ref": "ref_7" }
```

The `double_click` tool accepts either variant. It performs a double left-click, and the `target` field of its input, `BetaBrowserDoubleClickInput`, is a `BetaBrowserClickTarget`. Two optional fields accompany the target. The `modifiers` field is a key chord held for the duration of the action, such as "shift", "ctrl+shift" or "cmd+alt". The `tab_id` field picks the tab to act on and falls back to the active tab when omitted.